**Q: Our pipeline authenticates with an Admin API key, so it should be able to attach External Storage through `inference_data_privacy` on `anthropic_beta_workspace`, correct?**

It can't. With the Anthropic Terraform provider, setting `inference_data_privacy` on `anthropic_beta_workspace` takes an OAuth token, or an API key that belongs to a user or a service account. An Admin API key is limited to one change in this block: it can set `safeguards_storage` to `none`. Even that is allowed only when two conditions hold together, namely that the organization is on zero data retention and that the change doesn't detach storage. Attaching External Storage falls outside that exception, so the pipeline needs one of the other credentials for it.